Refused saves on the Security posture page in claude.ai occur when the page declines to save an attestation because of the comment attached to it. A member's role has no effect on these refusals. They apply to a member attesting through a custom role with **Can manage**, and they apply in the same way to an **Owner**.